**Q: Our team has started using Claude Code cloud sessions, and I'd love everyone to work in an environment we've set up rather than whatever they build themselves. How far can I take that?**

On Anthropic-hosted infrastructure you can set the starting point, though you can't make it the only option. Anthropic's enterprise guide to securing coding agents (November 23, 2026) calls this the baseline: organization Owners create shared environments on the Cloud environments page, with settings that members can't change, and pick one as the organization's default environment.

The limit is that developers can still create personal environments with their own settings on Anthropic-hosted environments. To lock containment, so that developers can't change it, the organization runs Claude Code on infrastructure that it operates itself.